**Where to follow the session's main agent**

To see what the agent running a Claude Managed Agents (beta) session is doing, read the session-level event stream. More threads appear as the session proceeds, from two origins: delegation to subagents and dynamic workflow runs. Those extra threads are created at runtime. The session-level stream itself, where the main agent's activity shows up, is named the primary thread.